Rain pushed a little-league tournament back by three days. The league's C# chatbot had uploaded the bracket PDF to Claude with a 24-hour lifetime, and the developer went looking for a way to extend it.

The Claude Files API offers none. `ExpiresInSeconds` on `FileUploadParams` is counted from the moment of upload and can't be changed later. After the file expires, any message that references it fails. The developer therefore uploads the bracket again with a longer value and switches the chatbot to the new ID:

```csharp
FileMetadata bracket = await client.Files.Upload(new FileUploadParams
{
    File = new BinaryContent
    {
        Stream = File.OpenRead("bracket.pdf"),
        FileName = "bracket.pdf",
        ContentType = new("application/pdf"),
    },
    ExpiresInSeconds = 604800,
});
```

That is seven days, inside the allowed 3,600 to 7,776,000 seconds. Expiry isn't a guaranteed-deletion control. The call needs C# SDK 12.41.0 or later and no beta header.